`slack_channels.list` in the Python SDK finds a Slack channel's ID in the Claude Tag API, a beta for Claude Enterprise organizations only. Filter it by Slack's own IDs for the workspace and the channel, then read `channel.id` from `page.data`. The returned ID starts with `slch_`, and it should be stored.

```python
client = anthropic.Anthropic()

page = client.beta.organization.claude_tag.slack_channels.list(
    slack_workspace_id="T01ABCD2EFG",
    slack_channel_id="C05HJKL6MNP",
)

for channel in page.data:
    print(channel.id)
```